An on-call setup in Claude Tag attaches a Bundle, and that Bundle changes only in claude.ai. It is one example of the Bundles that the Claude Tag API (beta, Claude Enterprise organizations only) can't change. A Claude Tag Bundle can hold the credentials that Claude uses with outside services from Slack, and for this group of Bundles the API isn't a way to modify them.